An earlier part's CAD model can be the starting point for estimating a new one, but it is never written to. Asked to change it in place, Claude is told to decline, because the adaptation always goes into a new document. Should that earlier model be missing, the estimate is built from the customer's drawing in a new document instead (path C2), with the reason given. In Claude for Manufacturing's rfq-to-quote skill, adapting a prior model this way is path B of the design step.